**Quick one: how do I get a one-hour cache for what the advisor model reads?**

Add a `caching` object to the advisor tool definition in your Messages API request. The tool is in beta and needs the `advisor-tool-2026-03-01` header.

```json
{
  "type": "advisor_20260301",
  "name": "advisor",
  "model": "claude-opus-5-6",
  "caching": {"type": "ephemeral", "ttl": "1h"}
}
```

This enables prompt caching for the advisor's own transcript across the advisor calls that the executor model makes within one conversation. The other accepted lifetime is five minutes, written `{"type": "ephemeral", "ttl": "5m"}`. The default for `caching` is `null`, so advisor caching stays off until you set the object.